**My connector is listed in `.mcp.json`. So the privacy-legal setup will mark it as connected, right?**

Not on that basis alone. The cold-start-interview skill in the privacy-legal plugin (from Anthropic's claude-for-legal repository) separates two states. A connector listed in `.mcp.json` is only *available*. A connector that actually responds is *connected*. The skill says that confusing the two "destroys trust."

It tells Claude to test each connector where possible by calling a simple MCP tool, such as a list or a search, and to report ✓ only when that call succeeds. Configuration alone is never grounds for a ✓. When there is no way to probe the connector, Claude is told to report it as configured but not verified, with a one-line how-to for confirming it.